**Zero data retention for structured outputs**

Zero data retention (ZDR) applies to Claude structured outputs on a qualified basis, with restrictions for Covered Models. Prompts and responses in these schema-constrained requests are processed with ZDR and aren't retained beyond the API response. Retention can still occur when a model's own data retention requirements apply, or where it is needed to comply with law or combat misuse. The JSON schema is handled separately and is cached for up to 24 hours since last use.